Catching `AnthropicException` covers every failed request made with the Anthropic Java SDK. Whenever a request to the Claude API fails, the SDK throws a subclass of this type, with causes that include a connection failure and an error response from the API. All of these exceptions are unchecked, which in Java means that a method may let them pass without a `throws` declaration or a `try` block. Adding a handler is therefore the developer's decision. Here `client` is an `AnthropicClient` and `params` is a `MessageCreateParams`.

```java
try {
    Message message = client.messages().create(params);
} catch (AnthropicException e) {
    System.out.println("Request failed");
}
```